`com.anthropic:anthropic-java-aws` adds Claude Platform on AWS to the Anthropic Java SDK, as an integration available in beta. The artifact sits alongside the base `anthropic-java` dependency and supplies `AwsBackend`, created through `AwsBackend.fromEnv()` or `AwsBackend.builder()`. Calling `fromEnv()` reads `ANTHROPIC_AWS_WORKSPACE_ID` together with the AWS default region/credential chain. The backend is then attached to the client:

```java
AnthropicClient client = AnthropicOkHttpClient.builder()
    .backend(AwsBackend.fromEnv())
    .build();
```